Two runs at a genealogy service left gaps. In the first, an engineer noticed a typo in the prompt for summarizing parish records and stopped the job midway. In the second, nobody touched anything, yet some records were still unprocessed a day later. The team's tracker labels both cases "skipped."

The Message Batches API tells them apart with two result types. `canceled` appears when the user canceled the batch before that particular request could be sent to the model, which is the typo case. `expired` appears when the batch reached its 24-hour expiration before the request could be sent to the model, which is the second case.

In both, the request never went to the model, and neither `canceled` nor `expired` requests are billed. The tracker can record each entry's result type next to its `custom_id`, the identifier assigned at submission, and use that list to decide which records to send again.